**Which Claude tool needs only a schema?**

Giving Claude a tool usually means providing the code that carries out the action. Searching the internet is an exception. A developer who wants Claude to find information online passes a short schema object, and Claude takes care of the search from start to finish without any search code from the developer. The feature that behaves this way in the Claude API is the built-in web search tool, which works once an organization has enabled it in its settings console.